**Q: A colleague told me the UI5 Modernization plugin's workflow only swaps out deprecated APIs. Is that all it does?**

No, deprecated API replacement is only one of the areas it handles. The five-phase workflow of UI5 Modernization, a plugin for SAPUI5 and OpenUI5 applications on the claude.com plugin marketplace, covers:

- test infrastructure
- manifest and component configuration
- module system globals
- deprecated API replacements
- CSP (Content Security Policy) compliance

Together, the phases upgrade a UI5 app to manifest version 2.0.0 with a minimum framework version of 1.136.0. So a full run deals with the app's test setup, its configuration and its use of globals as well as its outdated API calls.